A research assistant for journalists keeps long conversations on a message thread and extracts some answers in a fixed JSON shape. Its developer sees refusals come back without one of the configured backup models having been tried.

The product uses server-side fallback, the Claude API beta (header `server-side-fallback-2026-07-01`) that retries a refused request on another model through the `fallbacks` field. Both design choices can limit it.

For a request on a message thread, the API might skip a fallback model. To reach a skipped model, the developer sends the full conversation without a thread.

Schemas are the other factor. Some requests that carry a schema, through structured outputs or strict tool use, get no fallback. `usage.iterations` lists each model that ran, in order, so it shows whether a fallback attempt took place.